**Where do the logins for our own server come from?**

A developer at a translation agency is standing up a document-processing agent and waits for Anthropic to send a key that her app will use to call the agency's server. No key is coming.

In self-hosted Claude Managed Agents, where the agency runs the server itself, Anthropic issues none of the credentials that the server accepts, and it holds none of them. Every accepted credential has one of three origins:

1. You set or created it.
2. Your identity provider issued it.
3. The server generated it, such as the token it hands a worker with each piece of work. A worker is a program that runs the agent's shell and file tools in a sandbox.

She should use a credential that the agency sets or creates, or one issued by its identity provider. When listing accepted credentials, she can sort each into one of those three groups.